Traces from a game studio's Claude workloads began arriving at an address that the platform architect does not recognize. He wants to see what the setting held before someone edited it.

In the Claude Compliance API's activity feed, `platform_telemetry_destination_updated` records updates to a telemetry destination's configuration. It includes state changes and changes of workspace scope, meaning the type, or the list through an update's `workspace_ids`. Workspaces that an update put on or took off the list are also recorded as separate `platform_telemetry_destination_workspace_added` and `platform_telemetry_destination_workspace_removed` activities.

```http
GET /v1/compliance/activities?activity_types[]=platform_telemetry_destination_updated
```

Previous and current values are recorded only for four settings: the endpoint URL, the traces URL, the content mode and the workspaces type. His question concerns a URL, so the activity carries the old and new value. For any other setting, he would not find before-and-after values.